One pass over a Claude API response is enough to treat thinking and answer text differently in C#. For every block returned by `client.Messages.Create`, the code asks whether it is thinking, and if not, whether it is text, receiving a typed `ThinkingBlock` or `TextBlock` on a match. The Anthropic C# SDK methods that perform these checks on the union are the `TryPick*` family.

```csharp
foreach (var block in response.Content)
{
    if (block.TryPickThinking(out ThinkingBlock? t))
    {
        Console.WriteLine($"[thinking] {t.Thinking}");
    }
    else if (block.TryPickText(out TextBlock? text))
    {
        Console.WriteLine(text.Text);
    }
}
```